**A pairing session: fast mode meets fallback on Claude Platform**

Two developers were extending a service that calls the Claude API with fast mode. They wanted another model to take over whenever Claude refused a request, which is called fallback.

"Before we touch the speed, which kind of fallback are we using?" asked Priya.

"Does it matter?" said Tomas.

"It does. There are two kinds. Server-side fallback is controlled by the `fallbacks` field in the request, and client-side fallback is done by middleware in the SDKs. For fast mode, what to set is given for each kind, so we have to pick before we configure anything."

They chose server-side fallback. Tomas wanted to know whether the fallback would run at the speed of the first try.

"There are rules for the speed a fallback attempt runs at, and we should read them," Priya answered. "A server-side fallback request is made of attempts. The rules for `fallbacks` say how each attempt's settings resolve and how the field works with other features."

"Then I'll name a second model and we're finished."

"Two checks come first. Is it one of the models that can take over a refused request? And what has to change in the request when it does?"

Tomas wrote their order of work on the ticket:

1. Fix the way of falling back.
2. Confirm the fallback model and the request changes that it needs.
3. Work out how the settings resolve for each attempt.
4. Apply what fast mode calls for under server-side fallback.